**Console hooks and the computer's managed hooks in Claude Code**

The `hooks` setting in the Enterprise Admin Console's Claude Code JSON runs commands on a developer's computer at events such as `PreToolUse`, and it needs Claude Code 2.1.336 or later. A computer can also have its own Claude Code managed settings that define hooks. In the terminal and in VS Code, the console's hooks don't replace those. Both sets run. This holds only where the console applies at all: if the computer's managed settings don't name the organization, Claude Code in the terminal and in VS Code ignores the console completely.